**Keeping and reusing a multi-agent plan**

Someone who likes how Claude organized a large multi-agent task in Claude Code may want to inspect that plan, adjust it, store it and repeat it later. All four are possible when the plan was written out as a JavaScript file and not held in a model's context window. That file is the orchestration script of a dynamic workflow (CLI v2.1.154 onward), and an orchestration worth keeping is one of the reasons to choose a workflow in the first place.